**Adding the bash tool to a Claude request**

Giving Claude the bash tool through the Messages API takes one entry in the `tools` array with two fixed values. The model refers to the tool as `bash` in its `tool_use` blocks, so that string goes in `name`. The versioned identifier that goes in `type` is `bash_20250124`.

```json
"tools": [
  { "type": "bash_20250124", "name": "bash" }
]
```